Claude's Support team provides PingFederate-specific guidance for single sign-on setup. PingFederate configurations vary significantly by version and deployment, so the standard steps for connecting PingFederate to Claude are only a general approach. Admins who run into issues with Ping SSO for Claude should include their Ping environment details when they contact Support.